`CLAUDE_CODE_MAX_RETRIES`, a Claude Code environment variable, was capped at 15 in version 2.1.186 (June 22, 2026). That release pointed unattended sessions to `CLAUDE_CODE_RETRY_WATCHDOG` instead. The two variables became linked in version 2.1.199 (July 2, 2026), which made `CLAUDE_CODE_RETRY_WATCHDOG` lift the cap of 15 on `CLAUDE_CODE_MAX_RETRIES`.